Settings for a vending-machine operator's restocking agent live in a table where every text column holds 255 characters. The agent acts for no particular user, and the developer wants to know whether the columns fit its sign-in details.

The agent uses a workload authorization grant, a Claude Managed Agents feature (beta, available by request) that lets an agent call an MCP server under its own identity. Its `wag` credential sits in a vault, and three fields in the credential's `auth` object have fixed maximums:

| Field | Maximum |
| --- | --- |
| `mcp_server_url` | 2,047 characters |
| `scope` | 512 characters, 16 values |
| `aud_tenant` | 256 characters |

A 255-character column is too short for the longest allowed value of all three. `scope` lists the OAuth scopes to request, separated by spaces, and must satisfy both of its limits. `aud_tenant` identifies your account on the authorization server.